**Our firm depends on a lot of outside parties, like prime brokers and custodians. Is there a way for AI agents to keep an eye on them without someone kicking it off by hand?**

Anthropic's guide "The AI investment firm" describes scheduled agents for this job, which it calls monitoring counterparties. The agents watch three kinds of information: ratings, spreads and news. Their coverage takes in prime brokers, exchanges, custodians and other counterparties, and they get the information through credit-data connectors. The guide presents this in its chapter on middle-office risk management, in the same use case as model validation with Claude Code.